Keeping the former community C# client for Claude in an existing .NET project requires one edit: the package reference has to change. The name `Anthropic` now identifies Anthropic's official C# SDK (version 10 and up), a different library from the community one that occupied versions 3.X and below. The community client, built by tryAGI, continues under a new NuGet name, so the reference to point at is `tryAGI.Anthropic`.